A newsroom's archive-research agent estimates the length of each expert consult by counting words in the returned advice. The developer wants to know whether the 2048-token ceiling has headroom and doesn't trust the estimate.

Word counts miss part of what the cap covers, since `max_tokens` on Claude's advisor tool limits thinking plus text. The tool (`advisor_20260301`, beta on the Messages API) lets an executor like Claude Sonnet 5.6 consult an advisor like Claude Opus 5.6, and the response reports exact sizes. Look in `usage.iterations` for the `advisor_message` entry matching each call and read its `output_tokens`.

Because the cap applies to every call independently, compare each value with 2048 separately instead of summing them. Calls that actually reached the cap also carry `stop_reason: "max_tokens"` on their result block.